To spread load, a job-board startup alternates its résumé-feedback calls between Amazon Bedrock and the Claude API. A request refused on Bedrock is passed to the next provider in the rotation, together with the token that was meant to lower the cost of the second try. The Claude API answers with a 400 error:

```text
fallback_credit_token: was issued on a different platform
```

Fallback credit, in beta on both platforms under the `fallback-credit-2026-07-01` header, lets a refused request move to another model without the conversation's caching being paid for twice. Its token can be redeemed only on the platform that issued it. The startup has two choices. It can pin the retry to Bedrock, where the refusal happened, and keep the token. Or it can let the rotation continue to the Claude API and leave the token out of the request.